**Worked example: adding a data point to an existing thesis**

Suppose an analyst has an investment thesis on ACME, the placeholder company used in the thesis-tracker skill from the equity-research plugin of Anthropic's anthropics/financial-services repository. She types "add data point to ACME", which matches the trigger phrase "add data point to [company]". The skill's other listed triggers are "update thesis for [company]", "is my thesis still intact", "thesis check" and "review my positions". They cover its intended uses: updating a thesis with new information, reviewing position rationale and checking that a thesis is intact.

Because the thesis already exists, the skill directs Claude to ask her for the new data point or development. She reports that margins were flat year over year.

Claude then writes an entry in the update log with five fields. It records the date and the data point that changed. Thesis impact says whether the news strengthens, weakens or neutralizes a specific pillar (a supporting argument), and here flat margins weaken the margin expansion pillar. The action is No change, Increase position, Trim or Exit, and the updated conviction is High, Medium or Low.

Next comes the running scorecard, which has one row per pillar. The skill's sample reads:

| Pillar | Original Expectation | Current Status | Trend |
|---|---|---|---|
| Revenue growth >20% | On track | Q3 was 22% | Stable |
| Margin expansion | Behind | Margins flat YoY | Concerning |
| New product launch | Pending | Delayed to Q2 | Watch |

The repository's README says its agents do not make investment recommendations, so this work is a draft for review by a qualified professional.